**Update Environment on Claude Platform on AWS**

On Claude Platform on AWS, the beta Update Environment method is reached at the host `aws-external-anthropic.$AWS_REGION.api.aws`. The curl call uses `--aws-sigv4` and `--user` with AWS credentials, and adds the session token in `x-amz-security-token` and the workspace ID in `anthropic-workspace-id`, next to the version and beta headers.

```bash
curl https://aws-external-anthropic.$AWS_REGION.api.aws/v1/environments/$ENVIRONMENT_ID \
    -H 'Content-Type: application/json' \
    -H 'anthropic-version: 2026-10-21' \
    -H 'anthropic-beta: managed-agents-2026-04-01' \
    --aws-sigv4 "aws:amz:$AWS_REGION:aws-external-anthropic" \
    --user "$AWS_ACCESS_KEY_ID:$AWS_SECRET_ACCESS_KEY" \
    -H "x-amz-security-token: $AWS_SESSION_TOKEN" \
    -H "anthropic-workspace-id: $ANTHROPIC_AWS_WORKSPACE_ID" \
    -d '{
          "description": "Python environment with data-analysis packages."
        }'
```